**Q: No `scc` on this machine. That means `modernize-assess` can't do its inventory, doesn't it?**

It still can. The inventory step of `modernize-assess`, in Anthropic's code-modernization plugin for Claude Code, has two fallbacks. Without `scc`, Claude runs `cloc legacy/$system` (`$system` is the system's name) and computes the COCOMO index, a relative size measure, itself as `2.94 × KSLOC^1.10`, where KSLOC is thousands of source lines of code.

If `cloc` is missing too, Claude uses `find` + `wc -l` by file extension and ranks complexity by decision keywords. For COBOL those are `IF`/`EVALUATE`/`PERFORM`; for C-family languages they are `if`/`for`/`while`/`case`/`catch`. The command also tells Claude to say which tool it used.